Before a release, a freelance web developer checks a client's site by hand: he opens a page, reloads it, steps back and forth through history and reads the text. He would like to know exactly which of those browser actions Claude could take on.

The Control Chrome extension in the Claude plugin marketplace lists ten tools, meaning named actions it gives Claude for working with Google Chrome. Going by their names, five concern tabs: `get_current_tab`, `list_tabs`, `switch_to_tab`, `close_tab` and `reload_tab`. Three concern navigation: `open_url`, `go_back` and `go_forward`. The last two are `get_page_content` and `execute_javascript`.

His routine lines up with that list. Opening a page matches `open_url`, reloading matches `reload_tab`, moving through history matches `go_back` and `go_forward`, and reading the text matches `get_page_content`. Control Chrome drives the browser through Chrome's AppleScript API.